The cold-start-interview skill belongs to the commercial-legal plugin, also called the Commercial Counsel Plugin, in Anthropic's GitHub repository anthropics/claude-for-legal. It runs an interview with a commercial contracts team to learn how that team practices, then writes what it learned into a team practice profile, a document describing the team's way of working. According to the skill's own description, "This is the only skill that should run on a fresh install."